`ant apply` keeps Claude API resources in sync with declarative files, meaning files that describe what each resource should look like. It covers six kinds of resource: agents, environments, skills, memory stores, deployments and vaults. The command is part of the `ant` CLI and requires version 1.30.0 or later, while vault files need 1.34.0 or later. The files are stored in your repository, so a change to any of them goes through the review process you already use for code.